**`anyOf` entries in the titled enum definitions of SEP-1330**

The `anyOf` array in `TitledSingleSelectEnumSchema` and `TitledMultiSelectEnumSchema` holds one object per option. In the meta-schema proposed by SEP-1330, the Model Context Protocol (MCP) proposal created 2025-08-11, each object requires a string `const`, which is the enum value, and a string `title`, which is its display name. Extra properties are not permitted.

```json
"anyOf": {
  "type": "array",
  "items": {
    "type": "object",
    "required": ["const", "title"],
    "properties": {
      "const": { "type": "string" },
      "title": { "type": "string" }
    },
    "additionalProperties": false
  }
}
```

Authoritative requirements are in the current MCP specification.